Developers who write Python, TypeScript or C# have an SDK, or software development kit, available when they deploy Claude in Azure, and Anthropic indicates that there is more beyond those three. A team accustomed to Azure can carry out the deployment with the tools and workflows it uses today. Anthropic calls this "Familiar workflows" and lists it as a feature of Claude in Microsoft Foundry.